# Comparing the three AWS routes for Claude token counting

AWS customers can reach Claude in three ways that have similar names: Amazon Bedrock, Amazon Bedrock (bedrock-runtime) and Claude Platform on AWS. All three offer token counting, the Claude Platform feature that estimates how many input tokens a message contains before it is sent. They differ in how many models they can count for.

| AWS route | Messages API token counting | Model coverage |
| --- | --- | --- |
| Amazon Bedrock | Available | All models |
| Claude Platform on AWS | Available | All models |
| Amazon Bedrock (bedrock-runtime) | Available, through `CountTokens` | Four models |

**The narrow route.** On bedrock-runtime, counting happens by way of `CountTokens`, an API that belongs to Amazon Bedrock. Its coverage is two Opus versions, Claude Opus 4.6 and Claude Opus 4.5, plus a single Sonnet model, Claude Sonnet 4.6, and a single Haiku model, Claude Haiku 4.5.

**The broad routes.** Amazon Bedrock and Claude Platform on AWS do not limit counting to that group of four. A developer who wants a count for Claude Opus 5.6 or Claude Sonnet 5.6, neither of which is on the bedrock-runtime list, has to get it from one of these two routes.

**Why the model matters.** A count reflects the tokenizer of the model named in the request. Claude Fable 5.2, for instance, uses the tokenizer introduced with Claude Opus 4.7, which yields roughly 30 percent more tokens than models before Claude Opus 4.7, with the exact increase depending on the content. A figure measured for Claude Opus 4.6 on bedrock-runtime is therefore no substitute for a count made with `claude-fable-5-2`.